# Troubleshooting: a Claude Code hook was supposed to block something, and it didn't

**Symptom.** You wrote a hook (a script that Claude Code runs at a fixed event in its loop) to stop an action, but the action went ahead. Work through these checks in order.

**Is the hook registered, and does it cover this call?** Run `/hooks` to confirm registration. Then read the configuration. In a PreToolUse entry, `matcher` selects the tool being watched, such as `Bash`. A hook may also carry an optional `if` field that narrows it to a specific command. With `"if": "Bash(curl *)"`, the hook is limited to that command and does not guard other Bash calls.

**Does the script exit with 1?** This mistake catches many people. Code 1 looks like an error, yet it is non-blocking, and Claude runs the command anyway. The blocking code on almost every event is 2, which also feeds standard error back to Claude as context. Every other non-zero code merely gets standard error logged while Claude carries on. Change `exit 1` to `exit 2`.

**Is it attached to PostToolUse?** That event fires after a successful tool call, so the call is already over and blocking arrives too late. A PostToolUse hook can still send text back to Claude, and it is the usual home for auto-formatting or auto-linting. To prevent a call, move the check to PreToolUse.

**Is it attached to an event that cannot be blocked?** A few events, including Notification and SessionStart, ignore blocking and continue regardless of exit code 2. They also treat standard error differently: SessionStart displays it to you only, and Notification ignores it.